An attorney for a toy maker is reviewing a junior's draft that says only "stop copying us soon." To explain what is missing, she can point to the letter structure in the cease-desist skill of the ip-legal plugin, from Anthropic's claude-for-legal repository.

In that structure, a cease-and-desist letter describes the infringing conduct specifically: who, what, where, when and the evidence. The demand is numbered, specific and proportionate. The deadline is a calendar date, together with a method of confirmation. A preservation demand covers documents, communications and metadata related to the accused conduct. The reservation of rights reads "without waiver of any claims or remedies, whether at law or in equity." The signature block names the approver set in the practice profile, the configuration file that the plugin's cold-start interview writes.